**Do I have to load the webhook key in code and hand it to the SDK on every call? It feels clumsy.**

You can skip that. When webhooks wake your self-hosted Claude Managed Agents workers, signatures are verified with a signing key in the `whsec_...` format. Set it in the environment of the process that receives the webhooks:

```bash
export ANTHROPIC_WEBHOOK_SIGNING_KEY="whsec_..."
```

The SDK reads that variable automatically for `client.beta.webhooks.unwrap()`, so the call works without the key being passed to it. The variable name has to be exactly `ANTHROPIC_WEBHOOK_SIGNING_KEY`. This key serves signature verification and matters only if you use webhook-driven wake. It is distinct from the `sk-ant-oat01-...` environment key, which opens the environment's work queue.